**Printing only the reply**

Position is an unreliable guide to where the answer sits in a Claude Messages API response, since a thinking block holding Claude's prior reasoning may come before it. This Python SDK example loops over all blocks and prints only the answer.

```python
client = anthropic.Anthropic()

response = client.messages.create(
    model="claude-opus-5-6",
    max_tokens=16000,
    thinking={"type": "adaptive"},
    messages=[{"role": "user", "content": "What is 8% tax on $75?"}],
)

for block in response.content:
    if block.type == "text":
        print(block.text)
```

The filtering rests on each block's `type`.